A centrally managed remote deployment of a Model Context Protocol (MCP) server replaces the copies that would otherwise run on each employee's laptop. It fits servers that need no local access, such as one that only wraps a SaaS API. Administrators then have a single instance to patch, audit and control instead of hundreds. The advice covers only servers whose work does not require access to the user's machine.